Kenji is a technical editor asked to tidy up the wording of a colleague's Claude Cowork plugin before it is packaged. Nearly every line in the skill files opens with "You should," and he wants to know whether there is a recommended way to phrase these steps.

There is. The create-cowork-plugin skill, which Anthropic publishes in its knowledge-work-plugins repository on GitHub, recommends an imperative writing style for skills, in which each instruction begins with the verb. Its example is to write "Parse the config file" rather than "You should parse the config file". This style sits alongside another of its best practices, that the body of a skill consists of instructions for Claude to follow. Kenji's edit is mechanical: he removes the "You should" opening from each step so that the action word comes first.